**Q: Admin console JSON: do announcements show in Claude Desktop? And how do I take away the iOS Simulator tools?**

Both are handled in the JSON on the Enterprise Admin Console's **Claude Code** page, and both apply in Claude Desktop 20.24353.0 or later, including values that were saved before that version.

The `companyAnnouncements` setting puts your announcement in the Code tab of Claude Desktop. SSH sessions are the exception and don't show it.

For the simulator, set `disableMobileSimulatorTools` to `true`, and Claude doesn't get its iOS Simulator tools:

```json
{
  "disableMobileSimulatorTools": true
}
```

The editor is at **Organization settings > Products > Claude Code**. Click **Save changes** after entering the object.